Moving backgrounds distract Samuel, a copy editor who uses Claude Code desktop for site scripts, so his computer is set to cut down on animation. He likes the idea of a koi pond behind his chat and asks whether it would keep still.

It would. When the system asks for reduced motion, every scene in Anthropic's Theme examples plugin rests in a composed picture, and the bursts of a `/fireworks` show stay hidden on purpose. With no theme set, a show still lays its own night sky over the window for its few seconds under that setting.

Motion also stops where the app draws without GPU acceleration. Whether the app's own Motion setting stops it depends on the version of the app, and the plugin reads no setting of the app. Samuel's system setting is enough to keep the scenes at rest.